Absence from the list is no evidence of a pass: a security control that the Compliance API's Security posture endpoint omits should never be tallied as Passed, and nothing in the response says which controls were omitted. If an earlier response for an organization contained `directory_sync_enabled` and today's does not, checking one set against the other exposes the gap. A control that has never appeared in any response for that organization stays undiscovered by this method. The field to compare across responses is each entry's `id`.